**`product_surface`: origin label, nullable and mutable**

`product_surface` tells which product a Compliance API local session (Claude Enterprise, on a user's machine) came from:

| Value | Product |
| --- | --- |
| `cowork` | Cowork in Claude Desktop |
| `claude_code` | Claude Code |
| `claude_science` | Claude Science |
| `claude_in_chrome` | Built-in chat of the Claude in Chrome extension |
| `office_agents` or `office_agents/...` | Claude for Microsoft 365 or a Google add-in |
| `null` | Product not recorded |

The value is derived from the session's most recent activity, so it can change over time.